**Worked example: a slow report tool in a Rust Managed Agents loop**

Suppose a Claude Managed Agents session (beta, under `client.beta()` in the Anthropic Rust SDK) has a custom tool that builds a sales report. A custom tool is one that your own program executes, and this one takes a long time. The first version runs it inside the event loop:

```rust
use anthropic::types::beta::sessions::events::{
    BetaManagedAgentsAgentEvaluatedPermission as Permission,
    BetaManagedAgentsEventParams as UserEvent,
    BetaManagedAgentsStreamSessionEvents as Event, EventSendParams,
};

let events = client.beta().sessions().events();
let mut stream = events.stream(&session.id).await?;
while let Some(event) = stream.try_next().await? {
    match event {
        Event::AgentCustomToolUse(call)
            if call.evaluated_permission == Some(Permission::Allow) =>
        {
            // run_custom_tool is your own function
            let output: String = run_custom_tool(&call.name, &call.input);
            let result = UserEvent::user_custom_tool_result(&call.id, output);
            events.send(EventSendParams::builder()
                .session_id(&session.id).events([result]).build()).await?;
        }
        _ => {} // other events omitted
    }
}
println!("turn complete");
```

*First flaw.* Control doesn't return to `try_next()` until the report is built and sent, so the loop answers a single tool call at a time and later events go unread. Waiting inline for a person to approve a call has the same effect. The remedy is to take the slow work out of the loop. As written, `run_custom_tool` is blocking code, which calls for `spawn_blocking`. An async version of the tool, or an async approval prompt, would go into `tokio::spawn`.

*Second flaw.* The last line may be false. The `while let` exits whenever the stream ends, and that can happen before the agent's turn is over. The `?` can likewise return a `try_next()` failure mid-turn. Report completion only after a `SessionStatusIdle` event whose `stop_reason.kind()` isn't `"requires_action"`, stop on `SessionStatusTerminated`, and treat any other exit as a reason to reconnect.